# A Conversation About Workspaces and Terraform

Two engineers were planning how to manage Claude Managed Agents resources on the Claude API.

"Our main service already runs on Terraform," said Priya, "so I'd use the `anthropics/anthropic` provider there. The prototype repository has no Terraform at all."

"For the prototype, use `ant apply` from the Anthropic CLI," Tomas answered. "That's the recommended route when a project isn't on Terraform yet. For the main service, remember the provider is in beta, so we should expect breaking changes."

Priya sketched her plan. "I'll switch between staging and production by changing `workspace_id` in the provider block."

"That won't switch anything. On the Claude API, `workspace_id` is optional, and the credential decides which workspace the provider acts in."

"What if I use a staging credential and name the production workspace?"

"The provider stops, because the two differ. To work in production, you need a credential for that workspace."

"Is there any case where the argument does pick the workspace?"

"One, starting with provider version 0.2.0. An API key that isn't scoped to a workspace acts in whichever workspace `workspace_id` names. The exception doesn't cover Admin API keys."

Priya wrote down the result: with a workspace's own credential, `workspace_id` can be left out or must match, and with an unscoped API key on provider 0.2.0 or later, `workspace_id` selects the target.